**Q: I leave Claude Code working while I'm away, and it stalls either on a question for me or on my usage limit. Any way to keep it moving?**

Each kind of stall has a setting. `askUserQuestionTimeout` lets an unanswered question auto-continue after idle time. `autoContinueAtUsageLimit` makes Claude Code wait in the open session and continue the task automatically after a claude.ai usage limit resets. That second key doesn't lift the limit; it resumes the work after the reset.

Both keys have the scope `User or managed`. Put them in `~/.claude/settings.json`, or have your organization include them in the managed settings it deploys. The project file `.claude/settings.json` and the local file `.claude/settings.local.json` are not valid places for them.